A freelance translator opens her Claude account settings and cannot find the name of the subscription she has been paying for. She remembers choosing the larger of the two Max tiers, the one labeled Max 20x, and now the plan picker shows something called Ultra sitting beside Max. She wonders whether her plan was discontinued.

The plan still exists under a different name. Anthropic's Claude changelog entry dated October 30, 2026 is titled "The Max 20x plan is now called Ultra". From that announcement on, Ultra is the name for what used to be Max 20x, and the name Max refers to the $100-a-month plan. When the translator reads older notes of her own that mention Max 20x, she can match them to Ultra in the plan picker.